**`cache_control` pays off from the second call**

`cache_control` marks a content block for prompt caching in the Claude API, and it takes two calls before any benefit appears. According to the Claude Cookbook prompt caching tutorial (August 14, 2024, run with `claude-sonnet-4-5`), the first request carrying it still processes all tokens and also stores them in the cache, so its timing is similar to a non-cached call. Later requests with the same `cache_control` read from that cache, and those are the ones that speed up.

```python
"cache_control": {"type": "ephemeral"}
```